# Decision guide: shaping how gateway models appear in Claude Code's picker

The picker is the model list that `/model` opens in Claude Code. When gateway model discovery is on (`CLAUDE_CODE_ENABLE_GATEWAY_MODEL_DISCOVERY=1` with an Anthropic Messages-format gateway), it includes entries from the gateway's `/v1/models` response whose `id` contains `claude` or `anthropic`. Choose the control that matches your goal.

**To limit which discovered models developers see,** use the `availableModels` managed setting. Discovery adds a model only when that setting permits it.

**To choose a row's name,** return a `display_name` that isn't the same as the `id`. Without one, Claude Code supplies the model's name for an `id` it recognizes and prints the `id` for one it doesn't. If the standard name suits you, omit the field: `my-gateway-claude-sonnet-4-6` alone is listed as `Sonnet 4.6`.

**To explain what a model is for,** return a `description`. The picker collapses it to one line and substitutes "From gateway" when it is absent. Descriptions need v2.1.257 or later, as earlier versions labeled all discovered entries "From gateway".

**To predict whether an entry gets a separate row,** compare it with the rows already in the picker. Claude Code adds no new row in three cases:

- The discovered ID equals an existing row's ID.
- Both IDs are spellings of the same Fable version.
- The discovered explicit ID is the model that a built-in alias resolves to at that time.

In the third case the alias row is the one displayed. As long as `sonnet` resolves to `claude-sonnet-5-5`, that ID folds into the `sonnet` row, and `claude-sonnet-5` stays separate.